One line in Fatima's morning summary worries her: a sales metric has dropped. As regional head of sales, she has a meeting in an hour and needs to know why, and her usual method is to search chat channels by keyword.

Since the briefing came from Cowork, the workspace in Claude connected to her messaging, task tools and dashboard, she can ask Claude to go deeper on that alert. Cowork pulls the related threads, tasks and history so she understands what is driving the number.

She continues the conversation with a follow-up prompt that names the metric and where to look:

```
Tell me more about the pipeline velocity drop. Pull the full thread from #sales, any related tasks, and what's been discussed about those slipping deals.
```